**Both Google Cloud variants covered, or just one?** *We may run a Messages API tool loop with thinking through Claude Models on Google Cloud, and I'm unsure whether that's preview territory.*

Both are covered, and the status is stable: Claude Models on Google Cloud is listed as stable in its Anthropic managed form and in its Google managed form. The same stable status applies on the Claude API, Amazon Bedrock, Amazon Bedrock (bedrock-runtime), Claude Platform on AWS and Microsoft Foundry. The feature itself, the Messages API tool loop with thinking, is stable as well. It is also ZDR (zero data retention) eligible, with one caveat: restrictions apply to Covered Models.